**Q: Smallest valid body for `POST /v1/agents`? Claude Managed Agents, just want a smoke test.**

Two fields are required: `name`, a human-readable string, and `model`, a Claude model ID.

```json
{
  "name": "Smoke test agent",
  "model": "claude-opus-5-6"
}
```

Both fields sit at the top level of the body. The API is flat, so there is no `agent:{}` wrapper object around them. Everything else is optional and also top-level: `system`, `tools`, `mcp_servers`, `skills`, `description`, `multiagent` and `metadata`.

The call creates a persisted, versioned agent object. Save its ID and reuse it when you start sessions, even for a test that runs repeatedly, since creating a new agent on each run leaves orphaned objects behind.